Three days after stopping partway through setup, an entity-management paralegal sits down again and hopes she will not have to repeat everything. She re-runs the setup command of Anthropic's corporate-legal plugin, from the claude-for-legal repository:

```
/corporate-legal:cold-start-interview
```

If the skill finds a paused configuration, meaning a partial CLAUDE.md carrying a `SETUP PAUSED AT` comment from her earlier session, it tells Claude to greet her with: "Welcome back. You paused at [section]. Your earlier answers are saved. Pick up where we left off, or start over?" The greeting names the section where she stopped and leaves the choice between resuming and restarting to her. The skill also instructs Claude not to re-ask questions she has already answered, since those answers were written into the partial configuration when she paused.